**I've built flat classifiers for years. What do I gain and lose by going hierarchical for ticket routing on the Claude API?**

The gain is nuance and accuracy. In a hierarchy, where a top-level classifier picks a broad category and a sub-classifier refines it, you can write a different prompt for each parent path. The Billing Questions prompt can concentrate on billing distinctions while the Technical Issues prompt handles technical ones. That more targeted, context-specific classification can improve accuracy and handle customer requests with more nuance.

What you risk is speed, because multiple classifiers can increase latency. For that reason, Anthropic recommends implementing the approach with the fastest model, Haiku, for example `claude-haiku-5-5`. The design is meant for cases with 20 or more intent categories.